**Decision Guide: When to Use the Malwarebytes Plugin in Claude**

Malwarebytes is a plugin in the Claude marketplace that checks items against Malwarebytes threat intelligence from within Claude. The questions below help decide whether it fits a situation.

**Is the item one of the types that the plugin verifies?** It covers four: links, emails, phone numbers and domains. Its marketplace tagline names three of them, "Check links, phones, and emails for scams," and the longer description adds domains.

**Has the action already been taken?** The listing places the check ahead of the action, before a user clicks, calls or replies. Someone holding a shortened URL would check it before opening it. A person with a missed call from an unknown caller would look up the number before calling back, and the recipient of a suspicious message would check before answering.

**What kind of answer is needed?** By the listing's account, the plugin supplies instant scam verdicts, risk levels and details about who owns a domain. A user who wants any of these three for an unknown caller, a shortened URL or a suspicious message is within the scope that the listing describes.

**Should the item be passed on to Malwarebytes?** The plugin works in the other direction too. A user who finds something suspicious can report the indicator back to Malwarebytes, and the stated reason for doing so is to help protect others.